**A quick demo that became production**

A bicycle-repair franchise stood up its parts-ordering agent for a demo, left the example credential in place, and let every login have full rights. Two years of daily use later, the upgrade from 0.17.0 ends with a server that won't come up.

Self-hosted Claude Managed Agents 0.20.0 refuses to start, for deployments coming from 0.17.0 or earlier, when either shortcut remains:

- **The sample server API key**, `<pick-a-strong-server-api-key>`, is publicly known. Replace it.
- **`admin` for everyone**, whether granted through `default_role` or through a group pattern such as `*`, must go. Give `admin` only to named groups.

The second change has a visible side effect. Callers with a lower role see only what they created, so shop managers who used to browse everyone's work will lose that view unless they belong to a named `admin` group.